**"Start small" with Claude's GitHub integration**

"Start small" is a recommended habit for adding GitHub repository content to a Claude project, which is a workspace where a set of chats share the same background documents. It means beginning with a small subset of the codebase so that you can see how Claude interprets your code. The file browser in the GitHub integration lets you pick individual files and folders. Repository content can be added only to a private project, one you haven't shared with other people.